**Two ways of concatenating reference and query in scArches**

In the scArches guide of the scvi-tools skill (Anthropic's bio-research plugin), reference and query cells are merged with `sc.concat([adata_ref, adata_query])` twice: once while extending a reference through model surgery, and once to plot both datasets together. In the surgery workflow the reference cells come from `reference_model.adata` after `scvi.model.SCVI.load("reference_model/")`.

| | Model surgery | Joint visualization |
|---|---|---|
| Origin label | `obs["dataset"]` | `obs["source"]` |
| Label values | "reference", "query" | "reference", "query" |
| Embedding stored beforehand | reference only, in `obsm["X_scVI_before"]` | each model's own, in `obsm["X_scVI"]` |
| After merging | `X` copied into `layers["counts"]` | neighbors and UMAP |

The surgery merge feeds Option B, full retraining, which the guide suggests for a large query. It calls `scvi.model.SCVI.setup_anndata(adata_combined, layer="counts", batch_key="dataset")`, builds `scvi.model.SCVI(adata_combined, n_latent=30)` and trains with `max_epochs=200`. The reference is not preserved exactly, although results may be better. `X_scVI_before` is the reference's `get_latent_representation()` output, saved before surgery.

No model is trained on the visualization merge. The reference model and the fine-tuned query model each embed their own cells first:

```python
adata_ref.obsm["X_scVI"] = reference_model.get_latent_representation()
adata_query.obsm["X_scVI"] = query_model.get_latent_representation()

adata_ref.obs["source"] = "reference"
adata_query.obs["source"] = "query"
adata_combined = sc.concat([adata_ref, adata_query])

sc.pp.neighbors(adata_combined, use_rep="X_scVI")
sc.tl.umap(adata_combined)
```

The joint UMAP is then drawn three times in a row of panels, colored by `source`, `cell_type` and `batch`.